**Agent tool hardening in Claude Code 2.1.210**

The Agent tool in Claude Code, Anthropic's agentic coding tool for the terminal, received a security change in version 2.1.210. That release hardened it against indirect prompt injection arriving via content that a subagent read. A subagent is an agent to which a session delegates work, and indirect prompt injection means instructions planted in material that a model reads rather than typed by the user.